A hook's call and a watch's poll are sometimes treated more lightly than a mod's own call under Claude Code's `hipaa-default` mod for HIPAA organizations. This happens at Claude Desktop starts where command-line denies do not count as managed, meaning the start neither goes through an SSH host's own launcher nor has unreadable `--managed-settings`. There the mod's call is stopped wherever the model's would be, while hooks and watches go unaffected unless they call Claude Desktop's Terminal. The denies in question are those sent as `--disallowedTools`.